**I'm drafting a charter for a Model Context Protocol Working Group and I'm stuck on the list of responsibilities. What categories am I expected to cover?**

The charter template in SEP-2149 (MCP Group Governance and Charter Template, created 2025-01-15, status Final) names four categories for a Working Group's In Scope list:

- **Specification Work:** the specific spec sections or SEPs that the group owns.
- **Reference Implementations:** SDK components or reference implementations.
- **Cross-Cutting Concerns:** areas that require coordination with other groups.
- **Documentation:** the group's documentation responsibilities.

These categories reflect what a Working Group is for, namely producing concrete deliverables such as SEPs, implementations and code. Interest Groups use a different, shorter list.